A developer trimming a Claude API conversation history may remove reasoning from previous turns, provided that no tool loop is in progress and that the removed block doesn't lie between two retained ones. Passing it all along remains the recommended choice when a new user turn begins. The API decides by model which ones stay, and stripped ones aren't billed. These rules govern thinking blocks sent back in `messages`.